**Answering a `wait` call (`wait_20261101`)**

A call to the `wait` tool in the Claude beta Messages API means the model is idle until a running tool call finishes, and it needs a reply like any other tool call. The request that follows contains a `tool_result` for the `wait` call itself. Each result that has become ready travels in that same request as a separate `tool_result`, and its `tool_use_id` is the ID of the call that the result belongs to.